A beekeeping advice app has a runbook for one complaint: "Claude ignored what it worked out about my hive last week." Step one is to compare the stored conversation for changes, and engineers lose hours finding none.

The Claude API tests a replayed `thinking` block (earlier reasoning sent back in a later request) in a fixed order, and the runbook should follow it. The model check runs first: can the model now reading the block read blocks from the model that produced it? The prefix check runs only afterwards: is the conversation before the block unchanged?

The better step one compares the request's `model` with the model that wrote the block. Claude Opus 5, for example, cannot read Claude Fable 5.1's blocks, so as of 2026-09-03 they are dropped from that call however intact the history is. Hunting for edits is step two.